**`cargo build --release` for the Rust MCP weather server**

`cargo build --release` compiles the Rust weather server from the Model Context Protocol (MCP) tutorial (revision 2026-07-28, `rmcp` crate). The resulting binary is written to `target/release/weather`. That file is what an MCP host such as Claude for Desktop launches, so its absolute path is the value later placed in the `command` field of the host's configuration.

```bash
cargo build --release
```